Inconsistent formatting across types of legal transcripts makes a hyperlink to the exact cited location especially useful to legal professionals. To get such links along with accurate results, Steno relied on prompt engineering, supplying Claude 3 Opus with plenty of guidance about how different transcripts were formatted. Anthropic's case study says this brought accuracy to the level attorneys demand in Steno's analysis platform, Transcript Genius.